A rendering service runs 3D jobs that must survive API trouble lasting longer than a minute. A reviewer rejected a patch that resends failed requests, citing the usual advice not to put a retry loop around the SDK.

This case is an exception. The service uses async tools on the Messages API, where a slow call gets a `"running"` result while the application does the work. In Anthropic's reference Python loop, the 10 SDK retries usually take under a minute. Once they're exhausted, the loop ends and its `finally` block stops the render.

If work has to outlast that, catch overload and connection errors and send the request again while calls are running. Put a delay between attempts and a limit on them. The extra retry layer is justified here because it keeps the running work alive.